**Q: Which TCP port does the mcpdo daemon listen on? I want to add a firewall rule for it.**

It has none. `mcpdod`, the background daemon that holds connections for the MCP Inspector v2 mcpdo tool, opens no TCP port, so nothing off the machine can reach it. Its endpoint is local and depends on the platform:

| Platform | Endpoint |
| - | - |
| macOS / Linux | Unix socket `mcpdod.sock` in the daemon directory (default `~/.mcp-inspector`) |
| Windows | Named pipe `\\.\pipe\mcp-conn-<hash>`, derived from the daemon directory |

Windows differs in one important way. No directory permissions surround the named pipe, so the bearer token that every request must carry is what guards the daemon there.